Approval gates, the steps where an owner confirms before work goes ahead, apply to a newly connected tool just as they apply to the connectors already in use. After `build-connector` has set up the connection, the tool is treated as one more optional connector. That is how report-pack, a skill in Anthropic's Small Business plugin, handles tools the owner brings in from outside its list.